Checking for conflicts stays with the practitioner or the firm when a new matter is opened in Anthropic's privacy-legal plugin (claude-for-legal repository). The intake that follows `/privacy-legal:matter-workspace new <slug>` asks about items such as the client and counterparty and records the user's answers as declared. Running a conflicts check is listed among the things the matter-workspace skill does not do.